A new design system in Claude shows up in its creator's + > Design system menu as soon as it has content saved in it, so it can be tested before sharing. The test is to ask for an ordinary deck without mentioning the brand at all. A deck that looks like the company means the design system works. A result that is close but not right calls for more examples: add finished decks or product screenshots, or sync from code, and then tell Claude exactly what to change. Design systems are in beta on Pro, Max, Ultra, Team and Enterprise plans.